**If I describe our process well in the planning template, does Claude still need to see our actual documents?**

Include them if you can. Claude designs better workflow solutions when it works from real artifacts, meaning the actual documents and data your process uses. If you have a sample report, a template you currently use, or example data, mention it in the workflow improvement planning template and upload those files alongside the completed template in Claude.ai. Anonymize a sample report before you share it. The most effective improvements come when Claude can see what you're working with in addition to reading your description.